**Q: I'm new to Managed Agents and want to give my agent a tool of my own through Terraform. Where does that go, and what do I fill in?**

Define it under `tools.custom` in the `anthropic_beta_agent` resource of the Anthropic Terraform provider. A custom tool has four optional attributes: `name`, `description`, `input_schema` and `permission_policy`.

The `description` says what the tool does and is shown to the agent to help it decide when to use the tool. The `input_schema` is the JSON Schema for the tool's expected input parameters, and its Terraform type is String, so the schema is passed as text. The `name` uniquely identifies the tool, and `permission_policy` is evaluated by the server for each call.

```terraform
tools = [{
  custom = {
    name              = "get_weather"
    description       = "Returns the current weather."
    input_schema      = "{\"type\": \"object\"}"
    permission_policy = { always_allow = {} }
  }
}]
```